**Questions and Answers: Preparing for Zoom Screen Share Capture on Windows**

The answers below describe the Zoom Meeting SDK for Windows as documented in the screen share raw data example of the partner-built Zoom plugin in Anthropic's knowledge-work-plugins repository.

**Does share capture need a different design from raw video capture?**
No. Both rely on `IZoomSDKRenderer`, the object that subscribes to a participant's data, and `IZoomSDKRendererDelegate`, the interface an app implements to receive it. For a shared screen the subscription uses `RAW_DATA_TYPE_SHARE` in place of `RAW_DATA_TYPE_VIDEO`.

**Which controllers are involved?**
Two, and `IMeetingService` provides both.

| Call on `IMeetingService` | Returns | Method used for capture |
|---|---|---|
| `GetMeetingShareController()` | `IMeetingShareController` | `GetViewableSharingUserList()` |
| `GetMeetingRecordingController()` | `IMeetingRecordingController` | `StartRawRecording()` |

The share controller's list identifies the users currently sharing. The example notes that raw recording must be started first because it is required for raw data access.

**What has to be included?**
Five C++ headers are listed as required: `meeting_service_interface.h`; two from the `meeting_service_components` directory, `meeting_service_components/meeting_sharing_interface.h` and `meeting_service_components/meeting_recording_interface.h`; and two from the `rawdata` directory, `rawdata/zoom_rawdata_api.h` and `rawdata/rawdata_renderer_interface.h`.

**How are the frame's bytes laid out?**
Share frames use YUV I420, a three-plane format. Luminance sits in the Y plane, whose size in bytes is the width multiplied by the height. Chrominance is split between the U and V planes, and each of those measures (width/2) * (height/2) bytes.